**Pointing a customer to a field during Zoom co-browsing**

A support agent helping with a form can highlight fields, and those marks show up on the customer's own screen. In the Form Completion Assistant use case of the partner-built Zoom plugin (Anthropic's knowledge-work-plugins GitHub repository), this feature is called Smart Annotation Guidance. Its sample style gives the mark a solid border two pixels wide in `#0e72ed`, plus a box-shadow, under the class name `.agent-highlight`:

```css
.agent-highlight {
  border: 2px solid #0e72ed;
  box-shadow: 0 0 8px rgba(14, 114, 237, 0.6);
}
```